**Q: If I send a cancel request for a BigQuery job, it's guaranteed to stop, and deleting a job does the same thing, correct?**

Neither part holds. The bigquery-api skill in Anthropic's claude-tag-plugins repository describes `jobs.cancel` in the BigQuery REST API as best-effort, so a stop is not guaranteed. You call it with `POST /projects/{p}/jobs/{jobId}/cancel`.

Deleting is a separate operation with a different purpose. `jobs.delete`, called as `DELETE /projects/{p}/jobs/{jobId}/delete`, removes the metadata for a job that has finished. In both paths `{p}` is the project and `{jobId}` is the job's identifier, and both methods take a `location` parameter.